**Tool permissions** control individual tools of Claude's Microsoft 365 connector. To find them, go to your connectors at claude.ai/customize/connectors/yours and select **Microsoft 365**. Set the tools that make changes to **Needs approval** if you want to approve them, and select **Blocked** to turn a tool off. **Always allow**, where you can choose it, lets Claude use that tool without asking until you select **Needs approval** again. In the **Auto** permission mode, Claude can use a **Needs approval** tool unprompted unless an automated check flags the action as risky.